On the last afternoon of the month, a print shop's developer gave a new client label to a Claude project, then pulled a usage report that evening. Work done after the change showed up with no label at all.

Nothing was lost in the request. A change to project tags, the key-and-value labels managed through the Admin API (beta, header `ce-project-tags-2026-10-09`), can take some hours to reach reports. Until it arrives, reports can list later usage under the previous value or under no value. They usually correct this within 1 or 2 days.

To see what the project carries, the developer calls `GET https://api.anthropic.com/v1/organizations/apps/projects/{claude_project_id}/tags`. For the month-end numbers, waiting a couple of days after any relabeling gives the report time to settle.